A size budget of under 500KB gzipped, not counting charts, applies to the build output of Canopy, the JIRA-like app specified for Anthropic's re:Invent 2025 coding agent demo. Engineering goals accompany the budget: loading states on all asynchronous operations, optimistic UI updates where they fit, uniform error handling, freedom from memory leaks over long sessions, modular React components, and efficient DynamoDB queries backed by well-designed global secondary indexes (GSIs). All of them belong to the technical-quality success criteria in `prompts/canopy/BUILD_PLAN.md`, a file in a GitHub repository that is now archived.